One tool call or tool listing in self-hosted Claude Managed Agents may reach an MCP server or gateway as several requests, each bearing the same signed agent identity token. A receiver that allowed every token just once would refuse the later requests of a legitimate call. For that reason the receiver should be set up to accept a `jti` it has already seen.